**Before letting an assistant summarize a shop's email**

A florist who runs her shop alone wants an assistant to read her Gmail each morning and tell her what came in, and she asks what could go wrong. Anthropic's Small Business plugin, in the GitHub repository anthropics/knowledge-work-plugins, addresses this in the file `small-business/shared/gmail-inbox-traps.md`. It names three traps that can make a mail-reading skill report something confidently wrong or leak something it should not.

The first is a label search by ID, which comes back empty without an error. The second is an inbox made up mostly of machine mail, so a raw count overstates how many people wrote. The third is an authentication code, such as a one-time password, copied out of the inbox into a summary. Each trap comes with a rule: search labels by display name, filter automated senders, and never quote authentication material.